A Model Context Protocol client should be able to respond to a failed resource operation identically on every server. To that end, the Filesystems Working Group is chartered to define typed errors covering cases such as permission denied, precondition failed, already exists and not found. The current behavior is less specific: a request for a resource that is missing comes back with the generic Invalid Params code, `-32602`.